An online language school records live text from its Zoom lessons. Mateo, who maintains the backend, notices that a Spanish class's transcript keeps switching languages whenever the teacher briefly explains something in English. He wants it to stay in Spanish.

The zoom-rtms skill in the partner-built Zoom plugin (GitHub repository anthropics/knowledge-work-plugins) calls this problem transcript language drift. According to the skill, the March 2026 protocol changes to Zoom Realtime Media Streams (RTMS) added two fields to transcript media handshakes: `src_language` and `enable_lid`. LID stands for Language Identification, and it is enabled by default, which means automatic language switching applies unless it is turned off.

For fixed-language transcription, Mateo needs both settings in the transcript media handshake. He supplies the lesson's language in `src_language` and sets `enable_lid: false` to force that fixed language.